`status.reason.type` records how a Safety Case ended in Enterprise Frontier Safeguards (beta), where a Safety Case is Anthropic's request to investigate messages. Its values in a closed file are:

- `responded`: Anthropic has your response.
- `window_ended`: no valid response arrived within 7 calendar days of `created_at`.
- `ended_by_anthropic`: Anthropic ended the case before those days ran out.

`created_at` is the UTC time at which Anthropic sent the case. The other timestamp, `updated_at`, only shows the file's most recent update by Anthropic.